**Q: We handle Zoom meetings, webinars and Video SDK sessions in one service. How does Zoom tell us that an RTMS stream is over, and do the payloads differ?**

Each product has its own stop event, sent when the RTMS stream ends. The Zoom plugin in Anthropic's knowledge-work-plugins repository lists three of them with payloads. Both `meeting.rtms_stopped` and `webinar.rtms_stopped` carry `account_id` plus an `object` containing `meeting_id` and `rtms_stream_id`. The Video SDK event, `session.rtms_stopped`, carries `account_id` plus an `object` containing `session_id` and `rtms_stream_id`. All three include `rtms_stream_id`, the unique stream identifier.

```json
{
  "event": "session.rtms_stopped",
  "payload": {
    "account_id": "account_id",
    "object": {
      "session_id": "session_id",
      "rtms_stream_id": "stream_id"
    }
  }
}
```